Grace, a release manager, watches Claude Code closely so she can interrupt it if it tries to run the production deploy script. She would rather have an automatic check that sees the exact command before anything executes.

A PreToolUse hook gives her that checkpoint. A hook is a handler, such as a shell command, that Claude Code runs automatically at a point in its lifecycle. PreToolUse fires once Claude has created the parameters for a tool and before the tool call is processed. For the `Bash` tool, the hook's input includes `tool_name` and `tool_input`, whose `command` field holds the shell command.

PreToolUse has decision control with four outcomes: allow, deny, ask, or defer the tool call. Grace's script can deny calls that contain the deploy command. The event doesn't fire for shell commands injected while a skill loads.